A site reliability lead has spent months tuning alerts and dashboards, and she worries that letting teammates question the monitoring system through an AI might alter that setup or show them other teams' accounts. Two properties of the New Relic connector for Claude answer her. The connector is read-only, so Claude can query and analyze New Relic data through it without changing alerts or dashboards. Visibility also follows the person who connects: as the marketplace listing puts it, "Claude sees only the accounts and data your New Relic user can access." A teammate whose New Relic user reaches a single account gives Claude a view of that account alone. The access her organization has already set for each New Relic user bounds what Claude can see.